**An OAuth metadata edit has no effect on an MCP tunnel connector**

You changed the OAuth metadata behind a Claude Enterprise MCP tunnel, and Claude still acts on the old values. The cause is Claude's saved copy of that metadata, which has no manual reset. The fix is to wait for a sign-in at which Claude rereads the metadata. Issuer and endpoint values entered in a Tunnel OAuth configuration are the exception, because the saved copy doesn't affect them.